In a shared spreadsheet, the two developers of a comic-lettering studio's workflow bot record each time one of them scrubs a stray access token from the bot's old notes: name in one column, date in another. Rows get forgotten.

Claude Managed Agents memory stores (public beta) already keep that record. A memory version is the immutable snapshot made by each change to a memory, and it carries `created_by`, an actor object identifying who made the change. After redaction, which scrubs a version's content, the version also has `redacted_at` and `redacted_by`, and `created_by` remains. One record therefore shows both the author of the change and the redactor. With the Python SDK:

```python
client.beta.memory_stores.memory_versions.redact(version_id, memory_store_id=store.id)

version = client.beta.memory_stores.memory_versions.retrieve(
    version_id, memory_store_id=store.id
)
```

Tokens should stay out of memory stores in the first place; use vault `environment_variable` credentials.